For Claude Opus 5.6, data retention of 30 days is required, except for organizations that qualify to use the model with Zero Data Retention (ZDR). Eligibility for Enterprise Frontier Safeguards (EFS), Anthropic's beta ZDR offering, lets you use EFS for this model. An organization that already has a Legacy ZDR arrangement might not need EFS, and should check whether that arrangement lets it use Claude Opus 5.6.